The cold-start-interview skill belongs to the commercial-legal plugin in the GitHub repository anthropics/claude-for-legal, and it runs the setup interview that records how a contracts team works. It sorts questions into two kinds. Quick ones take a tap: pick A/B/C, give a dollar number, answer yes or no. Others need the user to type, describe something or share a document, such as the playbook, the escalation matrix or the seed agreements (signed contracts read during setup). For the second kind, the skill tells Claude to say "This one needs a typed answer — I'll wait" and to hold the next question until the user responds.